**Q: In `shopping_agent_sdk`, I figure passing `user_id` to `make_options` gives me durable shopper memory out of the box. Is that how it works?**

It isn't. In this Claude Agent SDK runtime of Anthropic's commerce-agents shopping agent, the toolset that `make_options` returns holds the session's provenance state and an in-memory `MemoryStore`. A host that has durable memory constructs `ShoppingToolset(memory_store=...)` itself and then builds the options the way the package's `agent.py` does.

As for the arguments, `make_options` accepts `backend` (your `StorefrontBackend`), `config`, `session_id`, `user_id`, `max_turns` and `skills_dir`. The last one names a project's own skills directory to use in place of `../skills`.